The GrowSurf plugin for Claude, used to build and manage GrowSurf referral and affiliate programs, includes six tools for creating and configuring campaigns. Its Claude marketplace listing names them as follows:

```
growsurf_create_campaign
growsurf_clone_campaign
growsurf_create_campaign_reward
growsurf_delete_campaign_reward
growsurf_create_campaign_webhook
growsurf_delete_campaign_webhook
```

Going by their names, two of them produce a campaign, two add or remove a campaign reward, and two add or remove a campaign webhook.